The Antwork plugin for Claude, a tool for planning and publishing social posts from chat, supports 14 networks according to its marketplace listing. They are Instagram, TikTok, LinkedIn, YouTube, X, Facebook, Threads, Pinterest, Bluesky, Mastodon, Discord, Telegram, Slack and Google Business Profile.